**Annotated listing: one `curl` call to the Claude Messages API, line by line**

The command below sends a message to the Claude API without an API key. It assumes that you have signed in to the `ant` CLI, Anthropic's command-line tool for the API, with `ant auth login`.

```bash
curl https://api.anthropic.com/v1/messages \
  -H "Authorization: Bearer $(ant auth print-credentials --access-token)" \
  -H "anthropic-version: 2026-10-21" \
  -H "content-type: application/json" \
  -d '{
    "model": "claude-opus-5-6",
    "max_tokens": 256,
    "messages": [{"role": "user", "content": "hi"}]
  }'
```

*The URL.* The request goes to `https://api.anthropic.com/v1/messages`, the Messages API endpoint.

*The first header.* `Authorization` carries the credential as a bearer token: the word `Bearer`, a space, and then the access token. The shell's `$(...)` substitution runs `ant auth print-credentials --access-token` and places its output in the header before `curl` starts. If the token has expired or is about to, that command refreshes it and prints the refreshed one, so the line needs no renewal logic of its own.

*The second header.* `anthropic-version` has the value `2026-10-21`.

*The third header.* `content-type: application/json` declares the format of the body. These three headers are all that the command sets.

*The body.* The `-d` option passes a JSON object with three fields. `model` is `claude-opus-5-6`, `max_tokens` is `256`, and `messages` is an array that holds a single entry whose `role` is `user` and whose `content` is `hi`.